**Still on Claude Opus 5 and reading the upgrade numbers. Did Claude Opus 5.5 get a roomier token limit in the SWE-bench Pro tests?**

No, the limit was the same. Anthropic's Claude Opus 5 runs on its SWE-bench Pro coding subset capped each turn at 16,384 tokens, and the later Claude Opus 5.5 runs of September 19 to 20, 2026 kept that cap.

All of the Claude Opus 5 runs took place on August 4, 2026. The figure at its default effort (effort being the setting that trades cost for intelligence) averages two runs, while the figure at `low` effort comes from just one. Keep that single run in mind when you lean on the Claude Opus 5 `low` result.